# Lab exercise: your first Sign in with Claude login

**Goal.** Sign one teammate in to a hiking-log website through Sign in with Claude, a Beta Service whose endpoints, parameters and behavior can change during the beta.

**Starting point.** The OAuth app already exists in the Claude Console. Three stages remain, in order: write the sign-in code, test it, and publish the app for review.

**Part A: the code.** Write the code that sends a visitor to Claude and signs them in. It can run in your app or website, or in your connector. Letting people sign up from a connector builds on the app and website steps, so learn those steps either way.

**Part B: the tester.** A new app starts in testing, and only its test users can sign in. You are on that list if you created the app. Your teammate isn't until you add them.

1. Open the app's **Settings** tab and find **Test users**.
2. Type the email address of your teammate's Claude account and click **Add**.
3. Click **Save changes**.

**Part C: the run.** Have the teammate sign in, and record two observations:

- Does Claude's approval page display your app's name?
- Does the token response hold an `id_token`?

Both answers should be yes.

**Part D: what comes next.** A passing test doesn't let the public in. Any Claude user can sign in only after you publish the app and Anthropic approves it. Before you follow the standard publishing steps, check whether one of four special cases applies: the app offers Linked billing, it is limited to your organization's members, Anthropic invoices your organization, or your default workspace is in the EU. Each of these works differently.